**Worked Example: Choosing an Architecture for Contract Review**

Suppose a team plans a contract review system and applies the decision framework from Anthropic's guide "Building Effective AI Agents". The framework rejects technical sophistication as the basis for the choice and asks instead that architectural complexity match business value. Its questions cover the level of control required, the complexity of the problem domain, resource constraints, and the need for deep domain expertise. This example follows the last two.

**Step 1: Check domain expertise.** For a single domain with established workflows, the guide recommends a single agent with specialized Skills. Skills equip an agent with domain-specific knowledge and provide deep expertise without the complexity of multi-agent coordination. In the guide's illustration, a contract review system might therefore start as one agent using legal skills.

**Step 2: Check resources.** The guide puts the token use of multi-agent systems at roughly 10-15x that of single agents. If the team's budget or tokens are limited, the recommended options are single agents or carefully designed parallel workflows. The team should do the math on expected volume before it commits to anything more complex.

**Step 3: Revisit the design as complexity grows.** The recommendation changes when multiple distinct domains require coordination, for example legal review working with financial analysis. For that case the guide recommends multi-agent systems in which each agent has appropriate Skills, which provides both specialization and coordination. The contract review system could then evolve so that one agent handles contract analysis, another handles risk assessment, and a third handles compliance checking, each with its own specialized Skills.